Server-side fallback, a beta feature, takes a request that Claude Fable 5.2 refused and retries it on another model. The beta covers two platforms: the Claude API and Claude Models on Google Cloud (Anthropic managed). It isn't the only route to a retry. The SDK middleware can retry a refused request on another model, and so can retry logic that you write yourself. A refused request is one that returned `stop_reason: "refusal"`.